**Files as the record: how the earnings-preview-single skill handles its data**

The S&P Global partner-built plugin in Anthropic's financial-services GitHub repository includes a skill called earnings-preview-single, which produces a 4-5 page equity research earnings preview as an HTML file. During research, the skill has Claude save raw tool results to intermediate files in `/tmp/earnings-preview/`. Phase 6, titled "Verification & Calculations" and marked mandatory, is the point where those files come back into use. Claude reads them with bash `cat` commands and performs its calculations on that clean data, so the integrity of the numbers depends on what was written to disk and not on compressed conversation context.

Ten files are read in this phase: company-info.txt, transcript-extracts.txt, financials.csv, segments.csv, prices.csv, peer-eps.csv, peer-market-caps.csv, consensus-eps.csv, kensho-findings.txt and earnings-dates.csv.

Phase 6 ends by adding one more file. Every derived value is written to `/tmp/earnings-preview/calculations.csv` under this header:

```
ticker,metric,value,formula,components
```

Each row therefore carries a result together with the formula and inputs behind it. The skill describes calculations.csv as "the single source of truth for all numbers in the report."

The same principle governs the writing of the report itself. Each number, quote, source URL and MCP (Model Context Protocol) function call reference in the HTML has to come from the intermediate files. Memory of earlier turns is excluded because, in the skill's words, earlier context "may have been compressed or summarized and WILL contain errors if relied upon." A data point absent from the files should be left out of the report.